**Where does an undocumented parameter end up?**

The destination of an extra parameter in the Anthropic TypeScript SDK depends on the call. A `GET` request usually carries it in the query, and a `POST` request usually carries it in the body. Two kinds of call discard it silently: `DELETE` requests, and methods that define no query or body parameters, such as batch retrieval. To get `baz` through in those cases, move it into the final argument:

```typescript
client.messages.batches.retrieve(id, {}, { query: { baz: "value" } });
```

The request options for this are `query`, which replaces the method's query parameters, and `body`, which replaces the whole body.